To see who posts about a niche on organic TikTok, Instagram Reels and YouTube, a brand can have those three platforms searched and get back an alphabetical list of creators. Each creator comes with public counts, posts found being one of them. The skill that does this is find-creators, which is included in the Claude marketplace plugin Hermoso Creators & Affiliates.